Within roughly a minute after a Bundle credential is deleted through the Claude API, Claude Tag no longer sends it. The underlying secret, however, is not revoked at the service by this action, so deleting the credential should not be treated as revoking it. This is the behavior of the beta Delete Bundle Credential endpoint in the organization Claude Tag API, whose deletions also cannot be undone.